After an afternoon of work with Claude Code, a web developer has a finished change to her signup form. The code reads well, but she wants to know how it holds up in the real application. Her habit is to click through the pages by hand each time.

Claude Code has a command for this moment. `/verify` checks the finished change against the running app. She types it in her Claude Code session once the change is complete:

```text
/verify
```

The command complements a prompting habit: asking Claude to run, test, compare, or verify in the same prompt as the task, so that it iterates instead of stopping after one attempt. That wording shapes how Claude works on the change, while `/verify` is what she runs to check the completed change against the app as it runs.